**Q: How can my Python code tell that a tool call in a Claude Managed Agents async tools session was already answered? The ID field seems to move around.**

The field name depends on the event type. Use `custom_tool_use_id` on `user.custom_tool_result`, `tool_use_id` on both `agent.tool_result` and `user.tool_result`, and `mcp_tool_use_id` on `agent.mcp_tool_result`. Collect those IDs in one set, `closed`, and skip any tool-use event whose ID is in it. Consult the set from inside your custom tool code as well: before a step that can't be undone, check that `call.id` isn't in `closed`.

```python
closed: set[str] = set()

def note_result(event) -> None:
    if event.type == "user.custom_tool_result":
        closed.add(event.custom_tool_use_id)
    elif event.type in ("agent.tool_result", "user.tool_result"):
        closed.add(event.tool_use_id)
    elif event.type == "agent.mcp_tool_result":
        closed.add(event.mcp_tool_use_id)
```